Customers of Hannah's pottery studio keep saying her newsletters never show up. She suspects something is wrong with how her domain proves its mail is genuine, but she does not want to sign up for a new service just to check.

The Bird plugin in the Claude marketplace offers some features that, according to Bird, work before the user even connects, with no account needed. There are three: grading any domain's live email authentication, analyzing email headers and DMARC reports (reports about a domain's email authentication), and searching Bird's docs.

Hannah can ask Claude to grade her studio's domain through Bird, or have it analyze the headers of one of her newsletters. If she later wants Claude to send messages through Bird, she connects the plugin and signs in with Bird at that point.